The Labels tag in the Zoom Mail API has six operations on two paths, as inventoried by the Mail reference of the Zoom plugin for Claude. The collection path lists and creates labels in a mailbox. The path ending in `{labelId}` gets, deletes, patches or updates a specified label.

```
GET    /emails/mailboxes/{email}/labels            list_labels_in_mailbox
POST   /emails/mailboxes/{email}/labels            create_label_in_mailbox
GET    /emails/mailboxes/{email}/labels/{labelId}  get_label_in_mailbox
DELETE /emails/mailboxes/{email}/labels/{labelId}  delete_label_from_mailbox
PATCH  /emails/mailboxes/{email}/labels/{labelId}  patch_label_in_mailbox
PUT    /emails/mailboxes/{email}/labels/{labelId}  update_label_in_mailbox
```